# Code review: an Argo CD runbook for replacing an MCP tunnel setup token

A teammate drafted this runbook for an MCP tunnel in Claude Enterprise, installed as `mcp-tunnel` through Argo CD with the team's own certificate authority (CA). The setup token is the credential that the setup component uses when it needs one.

```text
1. Delete the tunnel-setup Secret and store the new token.
2. Set setup.skip: false and sync.
3. Revoke whatever credential was in the old Secret.
4. Reuse this runbook for the kubectl apply cluster.
```

**Step 1.** If the old Secret holds the wrong credential, record which one before deleting. Argo CD follows the Helm instructions here, so spell them out. The token goes in `tunnel-setup` under the key `setup-token`:

```bash
kubectl -n mcp-tunnel delete secret tunnel-setup --ignore-not-found
(
  printf 'Setup token: '; read -rs TOKEN; echo
  [ -n "$TOKEN" ] && printf %s "$TOKEN" |
    kubectl -n mcp-tunnel create secret generic tunnel-setup \
      --from-file=setup-token=/dev/stdin
)
```

Note the expected output, `secret/tunnel-setup created`.

**Step 2.** Say "full sync", and add a line that sets `setup.skip` back to `true`, because this install has its own CA.

**Step 3.** An API key or token stored by mistake remains valid, but revoking it blindly is wrong. A connect token, the separate credential listed under **Connect tokens**, must be replaced instead of revoked when an install uses it. For anything else, revocation cuts off its other uses, so look for those first and then have it revoked. If it was another tunnel's setup token, it appears on that tunnel's page.

**Step 4.** Remove it. `kubectl apply` requires your own server certificate, and setup doesn't run with that certificate option.

Add one precondition as well: on a research preview tunnel, these instructions need release 3.0.0 or later.